**Q: After a document has been read, who can do what in the claude-for-legal security model?**

The managed-agent cookbooks in anthropics/claude-for-legal put two tiers after the readers, which are the workers that touch untrusted documents. Analyzers receive structured JSON from the readers, apply rules from the user's configuration, and have MCP read access for verification. They have no Write. Writers produce the final output and are the only tier with `Write`, and they never see raw documents. The orchestrator that calls these workers holds no Write and reads no raw documents. The repository describes its role as "It routes, it does not handle."